**My test session asked for an MCP tool and is just waiting. Also, what marks a pass for the early grant tests?**

If the tool call waits, confirm it. For workload authorization grants (beta) on self-hosted Claude Managed Agents, the first two tests are read from the session's events. In test one, start a session with only the vault that holds the `wag` credential and ask for an MCP tool. It passes when the events include `agent.mcp_tool_result` with the tool's answer. In test two, repeat with no vault. The expected outcome there is an error: a `session.error` event must show `no credential is stored` for that MCP server's entry. Two refusal tests follow, and those are judged from your servers' logs.